**Q: Long-horizon coding agent demo, AgentCore logs silently dropped. What do I edit?**

A: Edit two OTEL (OpenTelemetry) environment variables in the Makefile. According to LEARNINGS.md in the archived repository anthropics/riv2025-long-horizon-coding-agent-demo, both need `-DEFAULT` appended to the log group name, because AWS Bedrock AgentCore creates the CloudWatch log group with that suffix:

```makefile
OTEL_RESOURCE_ATTRIBUTES = \
  service.name=$(AGENT_NAME),\
  aws.log.group.names=/aws/bedrock-agentcore/runtimes/$(AGENT_RUNTIME_ID)-DEFAULT

OTEL_EXPORTER_OTLP_LOGS_HEADERS = \
  x-aws-log-group=/aws/bedrock-agentcore/runtimes/$(AGENT_RUNTIME_ID)-DEFAULT,\
  x-aws-log-stream=runtime-logs,\
  x-aws-metric-namespace=bedrock-agentcore
```

The second variable also names the log stream, `runtime-logs`, and the metric namespace, `bedrock-agentcore`. After saving the Makefile, apply the values to the runtime:

```bash
make update-runtime-env
```

The repository is no longer maintained and is provided as-is for reference.